On Monday, Lena sent her manager a link to a Claude Code session so he could read her database migration plan. On Wednesday she returned to the same session and started drafting unrelated experiments, treating the link as a frozen copy of Monday's work.

The link is not a snapshot. Recipients of a shared Claude Code cloud or Remote Control session see the conversation as it stood when it was shared, and they also see messages added afterwards, until the sharer stops sharing. Her manager can open the same link and read Wednesday's prompts and replies.

If Lena doesn't want later work visible, she sets the session's visibility back to **Private** before continuing, which stops the sharing. Archiving the session would not do it, because the link keeps working after a session is archived.